A digital publishing company is pausing the program that reports Anthropic's access events, and a developer is rushing to export the signed history, assuming it vanishes on the last day.

Disenrollment removes nothing. The Access Transparency transparency log, a beta append-only record read through the Compliance API, has no expiry, and Anthropic does not delete its entries. When an organization stops using Access Transparency, its log stays readable through the same endpoints. Enabling Access Transparency again later continues that same log.

The log is kept even after the organization itself is deleted, because removal of entries is the change it exists to detect. One consequence concerns event data. Each entry, called a leaf, serializes an event's documented fields, and entry bundles hold those leaf fields. They are therefore kept for as long as the log is.